Each time a freelancer on a website-building marketplace clicks "Audit my theme", the backend must start a fresh run of an existing agent, give the run a readable name, and hand it the code.

That run is a session in Claude Managed Agents. The TypeScript SDK creates it with `client.beta.sessions.create`, pointing at an agent and an environment that already exist:

```typescript
const session = await client.beta.sessions.create({
  agent: { type: "agent", id: agent.id, version: agent.version },
  environment_id: environment.id,
  async_tools: { type: "enabled" },
  title: "Theme audit",
  resources: [
    {
      type: "github_repository",
      url: "https://github.com/owner/repo",
      mount_path: "/workspace/repo",
      authorization_token: process.env.GITHUB_TOKEN,
      checkout: { type: "branch", name: "main" },
    },
  ],
});
```

`title` names the session, and `resources` attaches things such as the GitHub repository shown. The click handler should reuse a stored agent ID and should not call `agents.create`, because the model, system prompt and tools are already set on the persistent agent.